# Controlling which programs run on SSH hosts in Claude Desktop on 3P

Claude Desktop on 3P (third-party deployments) can run Code sessions on a remote machine over SSH. Two managed-configuration keys govern which programs start there.

The first is `sshHostProgramsPreinstalled`, a boolean shown as "Use preinstalled programs on SSH hosts" and available since version 6.6395.0. With it on, the app takes Claude's helper only from `/usr/libexec/claude-desktop-ssh`, a root-owned folder that the administrator fills. Claude Code comes from the same folder unless a launcher on the host locates it. The app uploads neither program. It refuses macOS hosts, Windows hosts and hosts that have not been prepared, and it does not stop code run as the user.

Because the folder is filled by hand, release timing matters. Updates to the app should be held until the hosts have that release's programs, or devices cannot connect.

The key is for device management only. Claude Desktop ignores it in a bootstrap server's response, and the Admin Console does not offer it. In Windows machine policy it hides all user policy. Switching it on or off interrupts work, and when no device policy can be read the app may still upload its programs.

The second key is `claudeCodeProcessWrapperEnabled`, a boolean named "Use Claude Code's corporate launcher" and available since 2.7032.0. It starts Claude Code through the launcher that `processWrapper` names in Claude Code's managed settings. The launcher comes from the device's managed settings, not from server-managed settings, and an SSH session to Linux or macOS reads the host's managed-settings files. Sessions on a Windows device or in WSL, tasks, connection tests and title generation do not go through the launcher.